**Q: A coworker told me that anything I run through Claude Code ends up as training data for Anthropic's models. We're on a Team plan. True?**

Not under your organization's Team or Enterprise terms. Those terms say that your code and your conversations in Claude Code are not used to train models. The exception is a choice made at the organization level: if your organization has opted to provide its data for model improvement, for example through the Development Partner Program, then that default no longer holds.

Feedback is a separate matter. When you send something with the `/feedback` command in Claude Code, Anthropic may use it to improve its products and services.